# Decision guide: does this service need a Claude Tag Bundle credential?

A Claude Tag Bundle can give Claude, working from Slack, access to outside services in several ways. Credentials that your systems manage through the Claude Tag API (beta, Claude Enterprise organizations only) are one of them. Start with how the service authenticates.

**Step 1: Pick the mechanism.**

| The service | What to do |
| --- | --- |
| Takes an API key, a password, or a private key | Add a Bundle credential |
| Uses another method, such as an OAuth sign-in or a client secret | Add a connector to the Bundle in claude.ai |
| Needs no credential | Allow its host |
| Is GitHub | Add repositories to the Bundle |

Bundle credentials also fit three operational needs. A pipeline or a secrets manager can rotate secrets through them, you can audit which credentials a Bundle holds, and you can make Claude stop using a credential.

**Step 2: Pick the credential type.** The secret that you hold decides it:

- Use `bearer` when the service expects an API key or token in an HTTP header.
- Use `basic` when you have a username and password.
- Use `gcp_service_account_key` when you have the key file of a Google Cloud service account.
- Use `oauth2_jwt_bearer` when you have a private key for the OAuth 2.0 JSON Web Token (JWT) bearer flow.

OAuth shows up in both steps. An OAuth sign-in or client secret calls for a connector, while a private key for the JWT bearer flow is a credential that the API can add.

**Step 3: Decide how far the credential reaches.** The create request carries a name, the service's hosts, and an `auth` object (`Auth` in the C# and Go SDKs) that contains the secret. Claude can use the credential with any HTTP method. All paths are covered unless you send path prefixes.